Planning a museum audio-guide script writer, a Python developer hears that the museum buys Claude through Google Cloud. He pulls out an old list of things that Claude on Vertex AI couldn't do and starts crossing ideas off. The project's request URLs, however, use the host `claude.googleapis.com`.

That host belongs to Claude Models on Google Cloud (Anthropic managed), which Anthropic operates. It behaves as the Claude API apart from its documented platform-specific exceptions, such as having no API keys and lacking most of the Admin API. Vertex AI is operated by Google and has its own endpoints, request format and feature set, and its feature limits don't apply here. `AnthropicVertex` is the wrong client as well. The right one, in beta, installs with `pip install -U "anthropic[google_cloud]"`:

```python
from anthropic import AnthropicGoogleCloud

client = AnthropicGoogleCloud()
```